**Rewinding and spotting a silent backend in the Claude Code VS Code extension**

After 60 seconds without a response from the backend, the spinner in the Claude Code VS Code extension was made to go red with the label "Not responding". Separately, a double press of Esc, or the `/rewind` command, brought up a keyboard-navigable rewind picker. Both behaviors were VS Code changes that shipped in Claude Code 2.1.83, dated March 25, 2026.